# Trace: one `run_tests` call from start to finish in Python

Follow a single call through a Python loop for Claude's async tools, the feature that lets an application report a tool call as running and deliver its output later, on models that support it. Claude has asked to test the `api` package through the Messages API.

**1. The work is submitted.** The loop hands the slow function `run_tests` to a thread pool and files the future under the call's ID. A second dict remembers the package, so that an error or a stop can be described by name.

```python
from concurrent import futures

executor = futures.ThreadPoolExecutor()
running: dict[str, futures.Future[str]] = {}
packages: dict[str, str] = {}

packages[tool_use_id] = package
running[tool_use_id] = executor.submit(run_tests, package)
```

**2. Claude gets an interim answer.** The loop returns a `tool_result` block with the same `tool_use_id`, the text "Started the tests of api. They are still running.", and `"status": "running"`. This is the running result.

**3. The loop waits.** One call blocks until any future completes or `seconds` pass:

```python
futures.wait(running.values(), timeout=seconds, return_when=futures.FIRST_COMPLETED)
```

**4. The finished call is taken out.** Futures that aren't done stay where they are. For a done future, the loop deletes the entry from `running`, pops the name from `packages`, and checks `future.exception()`.

**5. The final result is built.** Here no exception occurred, so `future.result()` supplies the content:

```python
{
    "type": "tool_result",
    "tool_use_id": tool_use_id,
    "content": "api: 227 passed, 1 failed (test_login)",
}
```

The ID matches the original call. Anthropic's example puts no `status` field on a successful final result. Had the work raised, the exception would have supplied the content instead.